**Spaced letters, rounded corners and gradient backgrounds in a scripted deck**

Three visual effects each have one working route in the `pptxgenjs` library. A gradient comes from a gradient image used as the background, because gradient fills are unsupported. Rounded corners require the `ROUNDED_RECTANGLE` shape, since `rectRadius` doesn't apply to a plain `RECTANGLE`. Spacing between characters is controlled by `charSpacing`; a script that sets `letterSpacing` gets no warning and no change. This guidance is Anthropic's, given to Claude in the `pptx` skill at `skills/pptx/SKILL.md` in the anthropics/skills repository.